# Sharing finance drafts in Claude: docs, slides and dashboards

Claude can deliver finance work, such as monthly variance commentary (the written explanation of why actuals differ from budget), as a doc, slides or a dashboard. All three are shared in the same way, but dashboards raise an extra question about whose data connection is used.

With Claude Docs, a team edits the commentary together inside Claude. A new doc starts out closed to everyone else, and nobody can open it until you share it. Once its figures match the budget-vs-actuals export, click **Share** and grant edit access to a reviewer, such as your controller. That reviewer has two ways to change the text: rewrite a line directly, or write a comment for Claude with **Send to Claude** checked.

A dashboard loads data through connections to tools such as your ledger. By default, it uses the connections of whoever is viewing it, so every person you share it with needs the ledger connected too.

Live sharing, a beta option, changes that default. It applies only when your organization allows it and you turn it on. From then on, results come from your connection and appear for everyone who can open the dashboard. That audience includes people with no ledger access and people who are given access later. Viewers can see all the data that a shared query returns, even data that the page doesn't display. They can also alter a query's parameters, and the altered query still runs with your access. For these reasons, check the query behind each chart before you switch live sharing on.